Cancellation matters when an MCP tool runs a long loop, and the MCP TypeScript SDK gives handlers a way to support it. A handler registered with `server.registerTool` can declare a second parameter, written in the `build-mcp-server` scaffold as `async ({ query, limit }, extra) => { ... }`. That parameter carries an AbortSignal, and the skill's advice is to check it inside long-running loops. The property that holds it is `extra.signal`.